**Run check** is the first thing to click when the risk detection page of a self-hosted Claude Managed Agents server says "Failed" or "Last check didn't finish". Waiting for the next check is the alternative. Should that attempt fail too, search the server log for `call failed` and read its `status`, which is your inference provider's answer. Then verify two things: the server's inference credential can call `claude-haiku-5-5`, and you've met the provider's requirements.